An IT administrator at a logistics firm emails staff each month with a list of websites where they should and shouldn't let Claude in Chrome work. Compliance with the email is patchy, and he wants a setting that enforces it.

Team and Enterprise admins can configure organization-level controls for Claude in Chrome. There are two kinds:

- **Allowlists** restrict Claude to accessing only approved sites.
- **Blocklists** prevent Claude from accessing specific sites, regardless of user permissions.

If he wants Claude confined to a short set of work tools, an allowlist fits. If he wants to rule out a few named sites, a blocklist fits, and it holds even when an employee has granted Claude permission on one of those sites. These controls belong to the Team and Enterprise plans, and the Help Center article "Claude in Chrome admin controls" covers them further.